`compose.config.oidc.yaml` is the settings file for a self-hosted Claude Managed Agents server that uses the quickstart's mock sign-in provider. In that setup, the email settings go into this file: the `mail` block that describes the SMTP server and the `console.url` value that alert emails link to. If the file already has a `console` section, add `url` there, because the server doesn't start with two of them.